# Troubleshooting: a site gets no client certificate in Claude Desktop on 3P

**Symptom.** A site asks for a client certificate in the built-in browser or a preview pane of Claude Desktop on 3P (third-party deployments) and receives none.

**Is the site listed?** Since version 5.11492.0, the string array `builtinBrowserClientCertificateHosts` names the sites that may have a certificate from the device's store. While it is unset, no site gets one. A listed site is given the first certificate that matches, and the user is not asked. Unlisted sites get nothing from these panes, which also make no background requests to a host you declared unless an entry names that host.

**Where was the value set?** Machine-wide device management is the only channel that works. A value that appears in the app but has no effect may have come from per-user Windows policy or the local configuration file, which are shown and not applied. A bootstrap server's response is ignored for this key. The Admin Console does not offer it, just as it does not offer `builtinBrowserDataImportEnabled` or `builtinBrowserSignInCodesEnabled`. The site-policy keys `builtinBrowserDefaultDomainPolicy`, `builtinBrowserAllowedDomains`, and `builtinBrowserBlockedDomains` differ, because the Admin Console sets them automatically.

**Has the app restarted?** A changed list takes effect at the next start.

**Does the entry match?** Entries use the `allowedEgressHosts` format:

| Entry | Meaning |
| - | - |
| `host` or `host:port` | A host, with or without a port |
| `*.example.com` | Its subdomains only |
| `[2001:db8::5]` | An IPv6 address, in brackets |
| `intranet` | A single-label name, matched exactly |
| `*` | Every site |

**Is a proxy in the path?** A TLS-inspecting proxy may ask for the certificate on a site's behalf. In that case the list should contain the site's name. Listing the proxy is the wrong fix.